**Q: I pasted our Console org's ID into the Merge Organizations search on claude.ai and got nothing. Is the invite list broken?**

Probably not. The search matches organization names, so an organization ID won't find anything. The list also displays only a limited number of results at a time, which is why searching for a distinctive part of the name works best. If the organization still doesn't show up, check two other causes. First, a single member with an email address outside your parent organization's verified domains keeps the whole organization off the list. Second, it may already belong to another parent organization, the entity that stores shared single sign-on (SSO) settings, with separate verified domains and SSO.